A freelance bookkeeper, Tomás, spends his mornings copying text out of files on his laptop into a chat window, checking sums on a separate calculator, and pasting in the same long month-end instructions. He wonders whether an AI application could reach these things itself.

It can, through the Model Context Protocol (MCP), an open-source standard for connecting AI applications to external systems. Using MCP, applications like Claude or ChatGPT can connect to three kinds of systems:

- **Data sources**, such as local files and databases
- **Tools**, such as search engines and calculators
- **Workflows**, such as specialized prompts

Tomás's chores map onto all three: his files are a data source, the calculator is a tool, and the month-end instructions are a workflow. With these connected over MCP, the AI application can access key information and perform tasks.